**Unlisted versus unknown skills on an MCP server**

A host holding a skill URI can skip `skills/list` and ask the Model Context Protocol (MCP) server about that URI directly with `skills/get`. If the skill exists but was never listed, the lookup returns its entry. If the server does not know the URI, loading goes no further. The Skills extension signals that case with the Invalid params error, code `-32602`.